`text_editor_20250124` is the text editor tool type that the Claude Academy course "Building with the Claude API" uses for Claude models whose names start with "claude-3". It is paired with the tool name `str_replace_editor`. The two values form the schema stub, the small object included in Claude API requests that Claude expands into the full text editor tool specification:

```python
{
    "type": "text_editor_20250124",
    "name": "str_replace_editor",
}
```

Models with other names use a different stub in that course.